**Q: I've got a Grafana dashboard's UID and I'd love to pull down its whole definition, and maybe remove it afterwards. How do I do both?**

Both actions use the same path in the Grafana HTTP API, with different methods:

```
GET /api/dashboards/uid/{uid}
DELETE /api/dashboards/uid/{uid}
```

As the grafana-api skill in Anthropic's claude-tag-plugins repository describes it, the `GET` response has two parts. The full dashboard JSON is under `.dashboard`, so read that key rather than treating the top level of the response as the dashboard. Next to it, `.meta` holds the folder, the permissions and the version. Sending `DELETE` to the path deletes the dashboard identified by `{uid}`.